**Q: I've been through the menus twice and can't find where to set a password for my Claude account. Where is it?**

You haven't missed it. It is not possible at this time to create a dedicated password for a Claude account. You log in one of two ways instead. "Continue with Google" opens a modal where you enter your Google email address and password, and that password belongs to your Google account. "Continue with email" sends a login link to the address you enter, under the subject line "Secure link to log in to Claude.ai." Both options appear on claude.ai, in the Claude desktop app, and in the Claude mobile apps.